**"Setup script failed" in a Claude Code cloud session**

A failed setup script means that the script exited with a non-zero status. In an Anthropic-hosted Claude Code cloud session, the setup script, if one is configured, runs when the repository is cloned to the virtual machine. Its failure has one of two outcomes. Either the session fails to start, or it starts without whatever the script failed to install. In the second case the session is still usable, and you can keep working in it.